**Taking the exemption now and the terms later**

A Claude Platform company may want its eligible **Internal use** organizations to use supported Covered Models, the models that require data retention, under their existing Legacy zero data retention, while postponing the Enterprise Frontier Safeguards (EFS, in beta) terms. That is possible: the terms remain available to accept afterward, and the marked use is kept. One limit applies, which is that no new organization gets created this way. When the Verification Portal displays the terms, the button to click is **Finish without terms**, or **Cancel** where it is absent.